Checking the rules extracted from a legacy system is a job for one business expert per domain, and the place to start is the P0 (critical) rules together with the closing question list. That suggestion comes from the README of Anthropic's Code Modernization plugin for Claude Code. The artifact under review is `BUSINESS_RULES.md`, and the command that comes after it is `modernize-review`.